# Wait or act? Sorting CMEK failures by whether time helps

Some failures with customer-managed encryption keys (CMEK) for Claude can clear after a pause, and others need a configuration change. Knowing which is which avoids both needless edits and pointless retries.

**Trying again later is reasonable**

- *A new role assignment on Azure Key Vault.* It can take a few minutes to come into effect, and verification can fail in the meantime. Wait, then try again.
- *`cmek_key_unreachable` (503).* The message opens with "The workspace's customer-managed encryption key could not be reached. Try again shortly." Retry the request. If the error keeps coming, check that the key is available in your key management service, or contact Anthropic support.

**A setting has to change**

- *Azure vault network rules that block Anthropic.* Compare the rules with the vault settings Anthropic needs.
- *`cmek_key_network_blocked` (400).* A KMS firewall, IP allowlist or similar control stopped the request, and the key itself might be fine. Allow Anthropic's published IP addresses in the network rules. If the configuration looks right already, contact Anthropic support.
- *Domain restricted sharing on Google Cloud KMS.* This organization policy blocks the grant to Anthropic's service account until you add an exception. Inspect the grant with:

```bash
gcloud kms keys get-iam-policy <your-key-name> \
  --project=<your-project-id> \
  --location=<region> \
  --keyring=<your-keyring-name>
```

- *A failed attach on Claude Platform on AWS.* That platform lacks a **Verify** step, so key problems surface when you attach the key. Fix the cause first, then click **Save** again.